# Decision guide: which Claude Desktop key controls which part of the app

Claude Desktop's managed configuration has separate boolean keys for its tabs and for several features. Each has an MDM name for plist or registry deployment, and most of the ones below also have a JSON path for local-file or bootstrap remote configuration.

**You want to control the Cowork tab.** Use `coworkTabEnabled`, available since v1.9659.0 (2026-05-27). JSON deployments write it as `coworkSurface.enabled`.

**You want to control the Chat tab.** Use `chatTabEnabled`, which arrived in v1.13576.0 (2026-06-16) and maps to `chatSurface.enabled`.

**You want advanced file analysis.** That is a second key, `chatAdvancedFileAnalysisEnabled`, from v1.14271.0 (2026-06-18), written as `chatSurface.advancedFileAnalysis`. Release v1.21459.0 (2026-07-14) took both chat keys out of Beta and left both opt-in.

**You want to allow Auto mode.** Use `autoModeEnabled`, added in v1.10628.0 (2026-06-02). The same release added `organizationPluginsUrl`, a string for the organization plugins endpoint.

**You want to turn off the skills and workflows bundled with the app.** Set `disableBundledSkills`, from v1.15962.0 (2026-06-25), or `workspace.disableBundledSkills` in JSON. Its name is a negative, unlike the "enabled" keys above.

**You are looking for a general beta switch.** `betaFeaturesEnabled` ("Allow beta features") is deprecated. It was added and deprecated in one release, v1.14271.0.

```json
{
  "coworkSurface": { "enabled": true },
  "chatSurface": {
    "enabled": true,
    "advancedFileAnalysis": true
  },
  "workspace": { "disableBundledSkills": true }
}
```

This file allows both tabs, allows advanced file analysis, and disables bundled skills and workflows.